"When we hire a technician, we hand over a binder explaining how this lab does things," says a research lab manager. "Can I give Claude something like that binder?"

The skill-creator guide, whose original text is kept in the plugin-dev plugin in anthropics/claude-plugins-official, describes such a thing and calls it a skill. It defines skills as modular, self-contained packages that extend Claude's capabilities by providing specialized knowledge, workflows and tools. The guide's own comparison is close to the manager's binder: skills are "onboarding guides" for specific domains or tasks.

By the guide's account, a skill transforms Claude from a general-purpose agent into a specialized agent, one equipped with procedural knowledge that no model can fully possess. The lab's way of working would go into one such package, built around a required `SKILL.md` file with optional bundled resources.